**Checking a Managed Agents agent against Anthropic's security guide**

A developer who wants to see how an agent's settings in Managed Agents line up with Anthropic's published security guide can have Claude Code make the comparison. Nothing is modified while it runs, so the agent's settings stay as they were. Claude Code gained this ability in release 2.1.304, where it is invoked through the `/claude-api` skill:

```
/claude-api managed-agents-secure
```